Consider an internal operations assistant with 120 actions, each one defined as a tool for strict tool use. Sent to Claude Opus 5.5, that tool list is far more than the 20 strict tools one request allows. Claude Opus 5.6 has room for all 120 in a single request, since its ceiling is 256. The larger allowance comes from the newer model's raised schema complexity limits.